A car-rental company charts token use for its fleet-rebalancing agent, which runs on Claude Opus 5.5 through the Messages API. Each run is told it has 80,000 tokens. A few bars on the chart poke above that line, and the developer files a bug.

The behavior is expected. The 80,000 figure is a task budget, a beta feature (header `task-budgets-2026-03-13`) set in `output_config.task_budget`, and it is a soft hint rather than a hard cap. Claude Opus 5.5 receives a running countdown and paces its work against it, but it might occasionally go past the total when it is mid-action and interrupting would be more disruptive than finishing. The API does not stop Claude at the budget.

A task budget by itself therefore guarantees no cost or latency ceiling. The enforced limit on output is `max_tokens`, which applies to each individual request.